**Q: How small should the first prototype be, and who should test it?**

Anthropic's guide "The Founder's Playbook: Building an AI-Native Startup" limits it to one interaction. Its prototype exercise for the Idea stage has three steps. Define the single core interaction your solution depends on. Direct Claude Code, Anthropic's agentic coding environment, to build only that. Then put the result in front of five people from your validated target profile, the group you identified as having the problem, and ask them to try it out. According to the guide, what you learn in those five conversations determines whether you keep building or go back to the drawing board.